**Q: How does the worker in a freshly launched container know which Claude Managed Agents session it's serving?**

Your orchestrator tells it through environment variables taken from the `work` item that the self-hosted poller yielded. The work item's own ID and the session's ID are separate values: `work.id` goes to `ANTHROPIC_WORK_ID`, while `work.data.id` goes to `ANTHROPIC_SESSION_ID`. In Python:

```python
env = {
    "ANTHROPIC_WORK_ID": work.id,
    "ANTHROPIC_SESSION_ID": work.data.id,
    "ANTHROPIC_ENVIRONMENT_ID": work.environment_id,
    "ANTHROPIC_WORK_SECRET": work.secret,
}
if "ANTHROPIC_BASE_URL" in os.environ:
    env["ANTHROPIC_BASE_URL"] = os.environ["ANTHROPIC_BASE_URL"]
```

`ANTHROPIC_BASE_URL` is simply passed through from the orchestrator. The secret is the session's credential, so never log it, and leave `ANTHROPIC_ENVIRONMENT_KEY` out of the container.